**Why locking only MCP customization still blocks a whole skills-directory plugin**

An administrator might lock just one kind of customization in Claude Code, such as `mcp`, and a plugin folder with no MCP servers at all then stops loading from `~/.claude/skills/` or a project's `.claude/skills/`. Those folders come from you or your repository rather than from a marketplace, so Claude Code skips the entire plugin as soon as any one kind is locked. The managed setting responsible is `strictPluginOnlyCustomization`, set either to an array of kinds or to `true`.